**My job runner marks a task complete as soon as the session turns `idle`. With dynamic workflows we're getting half-finished output. Why?**

An `idle` session in Claude Managed Agents (beta) can still have unfinished dynamic workflow runs. Only a running run keeps the session `running`; an idle run doesn't. When every open run is paused, the session can report `idle` even though no run has ended. That happens at the budget, where the stop reason is `budget_reached`, or after you interrupt the session. Track completion per run by waiting for each run's `workflow_run.status_ended` event. For runs the budget paused, raise or remove the budget. For runs your interrupt paused, send a `user.message` asking the agent to continue. A paused run might not end by itself.